A crossword-hint app lets its developer swap Claude models from a config file. One old line in that file turns on longer reasoning for every request, and the developer wants to know which models can take that line before adding more to the list.

The line sets `thinking.type: "enabled"`, which the Claude API calls extended thinking. Only Claude 4.6 and earlier models and Claude Mythos Preview accept it. Any other model does not, so the app should send the setting only when one of those models is selected. Adaptive thinking is a separate setting, written `thinking={"type": "adaptive"}` in the Python SDK.

Even on the models that accept extended thinking, one request type refuses it. A prompt cache pre-warm, the `max_tokens: 0` call that fills the cache before traffic arrives, returns an `invalid_request_error` when `thinking.type` is `"enabled"`.